**Claude on Bedrock, TypeScript, `InvokeModel`. Which client?**

Use `AnthropicBedrock`. It is the client for the `InvokeModel` API on Amazon Bedrock's `bedrock-runtime` endpoint, and it comes from the Anthropic TypeScript SDK's Bedrock package:

```bash
npm install @anthropic-ai/bedrock-sdk
```

That one install provides a second client too, `AnthropicBedrockMantle`, which goes with the `bedrock-mantle` endpoint. The endpoint therefore decides the choice: `bedrock-runtime` with `InvokeModel` calls for `AnthropicBedrock`, and `bedrock-mantle` calls for `AnthropicBedrockMantle`. Claude Platform on AWS is a separate offering with a different package, `@anthropic-ai/aws-sdk`, and its `AnthropicAws` client is available in beta.